The Claude Haiku 5.5 extraction reports shown in the Claude Cookbook recipe "Using Haiku as a sub-agent" are structured Markdown documents, one for each of Apple's quarterly statements. A sub-agent in this recipe is a Haiku call that extracts information for Claude Opus 5.5 to use later. The sample reports share numbered headings: 1. Document Identification, 2. Total Net Sales for the Quarter, 3. Net Sales by Category, 4. Net Sales by Reportable Segment, 5. Key Contributors to Changes in Net Sales, and 6. Supplementary Context.